A game studio's backend engineer, Priya, kicks off a background job that tidies up what her support agent remembers. A minute later she realizes she pointed it at the wrong store of memories. The job hasn't finished, and she wants it stopped rather than left to run.

In the Claude API, that job is a dream: an asynchronous job that reads a memory store and past sessions and writes a reorganized version of the store. The Dreams API, which is in research preview, has a Cancel a Dream endpoint for this case:

```
POST /v1/dreams/{dream_id}/cancel
```

The call stops a dream whose status is `pending` or `running`, so it works whether Priya's job is still waiting or already under way. If the dream has already `completed` or `failed`, the request returns a 400 error instead.